# Debugging diary: a 404 from `action_urls.create`

**09:10.** The job is to produce an enrollment link, the URL that takes an end customer to Anthropic's Verification Portal to link their user profile to their Anthropic organization. We call the Claude API with the Python SDK, and the request comes back `404`:

```python
client = anthropic.Anthropic()

action_url = client.user_profiles.action_urls.create(
    "uprof_011CZkZCu8hGbp5mYRQgUmz9",
    action={"type": "enroll_end_user"},
)

print(action_url.url)
```

**09:25.** First suspicion: the wrong method. The standard call lives outside the beta namespace and maps to `POST /v1/user_profiles/{id}/action_urls` with `action.type` set to `enroll_end_user`, which matches our code. The beta method `client.beta.user_profiles.create_enrollment_url()` is for Claude Platform on AWS. There the request is `POST /v1/user_profiles/{id}/enrollment_url`, bodiless, with `anthropic-beta: user-profiles-2026-08-18`, and it returns the same `url` and `expires_at` fields. We aren't on AWS, so the method is right.

**09:40.** A `404` here has two meanings: the profile ID can't be found, or creating enrollment links isn't enabled for our organization. The status alone doesn't separate them, and the ID is the thing to check first.

**09:55.** The ID is correct, which leaves enablement. An organization without it can skip enrollment links, as can one with no customer who needs an Anthropic program through it.

**10:05.** A teammate proposes a workaround: copy the shape `https://portal.anthropic.com/enroll?enrollment_token=...` and build the address ourselves. Rejected. The format can change, so the URL must never be built or parsed in our code. When the call succeeds, `action_url.url` goes to the customer unmodified.